**Q: I ran the single-cell-rna-qc skill from Anthropic's bio-research plugin, so doublets and batch effects are handled now, correct?**

No. The skill's QC workflow leaves out four steps, which its scverse QC guidelines list as advanced QC considerations handled by other tools. Ambient RNA correction is done with SoupX, CellBender or DecontX. Doublet detection, which finds droplets holding two or more cells, uses scDblFinder, scrublet or DoubletFinder. Cell cycle scoring uses scanpy's `score_genes_cell_cycle`. Batch correction uses Harmony, scVI or ComBat. Of these, the guidelines call doublet detection always recommended for droplet-based data, while the other three depend on conditions in your dataset, such as high background RNA or data from multiple batches.